**Decision guide: responding to a 400 from the Claude API's beta IP Allowlist**

A request to the Claude API's beta IP Allowlist that returns HTTP status 400 can match one of six defined errors: `ip_allowlist_cannot_remove_last_range`, `ip_allowlist_duplicate_range`, `ip_allowlist_range_too_broad`, `ip_allowlist_too_many_changes`, `ip_allowlist_too_many_ranges` or `ip_allowlist_would_lock_out`. Read `error_code` first. The same value appears again inside the `details` object, sometimes with extra fields. This guide covers three of the six.

**If the code is `ip_allowlist_cannot_remove_last_range`:** the list is enforced, and an enforced list cannot be empty. There are two ways forward. Add a range so that the list has an entry, or turn enforcement off first.

**If the code is `ip_allowlist_duplicate_range`:** two elements of `ip_ranges` are the same network. Look at `ip_range` in the details, a string that gives the network in normalized form, and use it to find the two matching elements so that one can be dropped.

**If the code is `ip_allowlist_too_many_changes`:** the request adds and removes more ranges than one request is able to. The details report `added`, the number of ranges the request adds, `removed`, the number it removes, and `max_changes`, the most changes a single request can make. Split the work and make the change over several requests, using `max_changes` to size each one.